**Q: I'm new to the prior-auth skill in Anthropic's anthropics/healthcare repo. My impression is that, unmodified, it leans toward asking for more information rather than turning requests down. Have I got that right?**

Yes. The default policy in the Prior Authorization Review Skill's `references/rubric.md` is called "Lenient Mode", and the file states its goal this way: "Request additional information instead of denying. Only approve when clearly supported." Lenient therefore doesn't mean easy approval, since a request still has to be clearly supported to get an APPROVE recommendation. The skill's README adds that in default mode the AI recommends APPROVE or PEND only and never recommends DENY. Those recommendations are drafts, and the payer organization remains fully responsible for all final authorization decisions.